# Review checklist for raw screen-share code in the Zoom Video SDK

Use these questions to compare Windows code against the raw data example in the Zoom plugin's screen-share subscription guide (`partner-built/zoom-plugin`, anthropics/knowledge-work-plugins). A share action (`IZoomVideoSDKShareAction*`) represents one share stream, and a delegate (`ShareRawDataDelegate*` in the example) is the object that receives that stream's frames.

**Are the right statuses handled?** In `onUserShareStatusChanged`, the example branches on `pShareAction->getShareStatus()`. Both `ZoomVideoSDKShareStatus_Start` and `ZoomVideoSDKShareStatus_Resume` lead to subscribing, while `ZoomVideoSDKShareStatus_Stop` leads to unsubscribing.

**Can one share be subscribed twice?** The example prevents that with a map keyed by share action, one delegate each. An action that is already present is skipped.

```cpp
std::map<IZoomVideoSDKShareAction*, ShareRawDataDelegate*> shareDataDelegates_;
```

**Is the delegate freed after a failed subscribe?** It enters the map only if `subscribe` succeeds; on failure the example deletes it.

**Is teardown complete?** Stopping takes three actions: `unSubscribe` on the pipe returned by `getSharePipe()` (guarded by a null check), deletion of the delegate, and removal of the map entry.

```cpp
void UnsubscribeFromShareRawData(IZoomVideoSDKShareAction* pShareAction) {
    auto it = shareDataDelegates_.find(pShareAction);
    if (it == shareDataDelegates_.end()) {
        return;
    }
    IZoomVideoSDKRawDataPipe* sharePipe = pShareAction->getSharePipe();
    if (sharePipe) {
        sharePipe->unSubscribe(it->second);
    }
    delete it->second;
    shareDataDelegates_.erase(it);
}
```

**Does frame handling block?** According to the guide, code that processes frames from the raw data pipe executes on the SDK thread and must not block.

**Is it ready for large frames?** The guide warns that share frames may be 1080p or 4K, so the handler should either work efficiently or queue frames for asynchronous processing.